The builder of a podcast production tool linked an episode editor agent to a show-notes helper without naming any particular revision, expecting the editor to pick up the newest helper automatically. Weeks later the editor is still using the first one, even though its own description has been edited since.

In Claude Managed Agents (beta), helpers appear in a `predefined_agents` list under `subagents` or `workflows`. The version that each entry references is set at two moments: when the listing agent is created, and whenever an update to the listing agent includes that list. An entry that omits `version` is set to the latest version at that moment and doesn't follow later ones.

The description edit didn't include the list, so the reference stayed put. An update to the editor that resends the list with `version` omitted sets the reference to the helper's then-latest version.